**Preventing Zoom webhook retries after a handler fails**

To keep Zoom from retrying a webhook when processing goes wrong, an endpoint can acknowledge the request with status 200 and record the failure in its logs for later investigation. Under this approach a successful handler and a handler that throws both end in `res.status(200).send()`, and the difference is a `console.error` entry naming the event that failed. The Express webhook server in "Meeting Details with Event Subscription", a use case of the partner-built Zoom plugin in the anthropics/knowledge-work-plugins repository, treats errors from its meeting event handlers in this way.